Confluence, Guru and Coda are the three alternatives to Notion listed by the design plugin in Anthropic's knowledge-work-plugins repository. Of the four products, Notion is the one whose MCP server (the connector that attaches a tool to the plugin) is included for this category; the other three are named as options. All of them serve the knowledge base connector category, which the plugin's files write as the placeholder `~~knowledge base`.